`QUERY`, `SMART_SUMMARY` and `SMART_RECORDING` are the AI Companion feature constants of the Zoom Meeting SDK, as listed by the partner-built Zoom plugin in anthropics/knowledge-work-plugins. `QUERY` stands for asking AI Companion questions, `SMART_SUMMARY` for meeting summary generation, and `SMART_RECORDING` for smart recording highlights. The plugin's Android example names them beside a call on `aiController`, an `InMeetingAICompanionController`.

```java
AICompanionFeature[] features = aiController.getAvailableFeatures();
// Features: QUERY, SMART_SUMMARY, SMART_RECORDING
```